**Questions and answers: agents and benchmarks in AI Fluency for Scientists (beta)**

*Why does this Claude Academy course go beyond chatting with Claude?*
A chat needs you to direct each step, which means the AI saves you time only while you are there. The course teaches working agentically: you hand over a whole workflow and then find out whether you can trust what comes back.

*What agent does a learner end up with?*
One that finds the new papers in the learner's field and delivers a report every week. The section on agentic work also produces a tested skill that does part of your work the way you would.

*Can't I judge a new model by its published scores?*
The course's position is that public scores say little about your own work. It has you build a five-task benchmark of your own, a repeatable way to measure whether AI is improving at the tasks you care about. When a model is released, the benchmark tells you in minutes whether it is better at your work.

*What else is built along the way?*
Besides the agent and the benchmark, learners set up a workspace in which Claude already knows their research, so they no longer have to explain it.

*Which skills does the course set out to teach?*
It names three. The first is getting help with the analysis of sensitive data while keeping the data unshared. The second is requesting answers you can check, with code, assumptions and sources visible. The third is handing off a full workflow and testing whether the result is trustworthy.